Daniel is a platform engineer at a logistics firm whose developers reach Claude Code through Amazon Bedrock. After reading that new sessions would soon start in a different mode for many subscribers, he needed to tell his team whether theirs would change too.

They will not change by default. Anthropic's Claude changelog says that new Claude Code sessions run in auto mode starting August 14 on Pro, Max, and Team plans. On six other routes, auto mode stays opt-in, meaning that it has to be chosen: Claude Enterprise, the Claude API, Claude Platform on AWS, Amazon Bedrock, Google Cloud, and Microsoft Foundry. Amazon Bedrock is on that list, so Daniel can report that the August 14 change does not make auto mode the default for his developers. A sister team that works through Google Cloud or Microsoft Foundry would get the same answer.